**Decision guide: AI or a plain filter in an email-agent listener**

The email-agent demo in Anthropic's claude-agent-sdk-demos repository includes a skill called listener-creator. It guides Claude in writing listeners, which are TypeScript files that react to email events. Every listener needs a way to decide whether an email matters, and the skill offers two: a simple filter on email fields, or a call to `context.callAgent()`, which sends a prompt to an AI model and returns a structured result.

*Is the trigger only about identity?* If so, simple filtering is the right tool. The skill lists three cases: checking an exact sender or recipient, basic pattern matching on email fields (for example "from specific domain"), and identity-based triggers such as all emails from one person. This fits the Simple Notification pattern, which filters on sender only, notifies, and optionally stars or labels. The skill says to use that pattern sparingly, only for requests like "notify me about ALL emails from X".

*Does the listener have to understand the message?* Then it should call `context.callAgent()`. That covers detecting urgency, importance or sentiment; classifying content or intent; extracting structured data from bodies; making nuanced decisions from context; and any logic that involves "understanding" the email. The matching pattern is the preferred AI-Powered one: a basic filter on sender or type, an AI classification, an action on the result, and a notification if it is important.

*Unsure?* The skill's rule is "Default to AI unless the filter is purely identity-based." It gives four reasons for preferring AI to hard-coded keyword lists: AI avoids brittle keyword matching, adapts to nuanced language and context, makes better decisions about urgency and categorization, and reduces false positives.